**`worktree.baseRef` and Claude Code subagent worktrees**

`worktree.baseRef` is the Claude Code setting that decides what new git worktrees branch from, and it governs subagent worktrees as well as those made with the `--worktree` flag. Both kinds share the same base branch. A subagent's worktree therefore branches from the repository's default branch, unless `worktree.baseRef` is set to `"head"`, the value that branches from your current local `HEAD`.